The `top_p` field has a default of `0.99`, and the Claude API's OpenAI SDK compatibility layer passes whatever value is sent through to the model. Claude 4.7 and later models and Claude Mythos Preview return a 400 error for any value other than `0.99`, so omit the field with them. A request that sets both `temperature` and `top_p` also returns a 400 error.